**Why a Claude API response that wasn't refused can carry stop details**

A developer may notice a populated details object on a Claude Messages API response that ended with an ordinary tool call. Normally that object is `null` unless the request was refused. Seeing it on every response is the behavior of Resumable Messages: once that feature is on, `stop_details` is always present and its `type` mirrors `stop_reason`. Abridged:

```json
{
  "stop_reason": "tool_use",
  "stop_details": {"type": "tool_use"}
}
```

The presence of `stop_details` therefore doesn't prove a refusal when Resumable Messages is on, whereas `stop_reason: "refusal"` does.